**`--load-progress` and `--load-interval` in MCP Inspector load testing**

`--load-progress <sec>` sets how often an MCP Inspector load test prints a progress line on stderr, and the default is `5` seconds. `--load-interval <sec>` serves a different purpose: it also reports the run as a time series, split into buckets of the given length. Both take a number of seconds, and both require `--load`, the flag that load-tests a tool instead of calling it once.